**Q: Anything to set up before I create an Enterprise Admin API key in claude.ai?**

That depends on which scopes (permissions) the key will hold. Two cases have a prerequisite in a Claude Enterprise organization:

* **Compliance API scopes:** enable the Compliance API first, then create the key.
* **`read:analytics`:** get access to the Claude Enterprise Analytics API first.

If one key needs both kinds of scope, finish both steps beforehand. Check your role as well. Creating the key takes the primary owner or organization owner role, and only the primary owner can select scopes beyond the Compliance API ones, which includes `read:analytics`.